Lower cost and longer responses come from the same place for Claude Sonnet 5.5. Halving its base prices of $2 input and $10 output per million tokens gives $1 and $5, which is what the 50% batch discount works out to. A response that needs more than the synchronous maximum of 128K tokens can run to 300K, a beta capability that depends on the header `output-300k-2026-03-24`. Both are features of the Message Batches API.